# Why a Specialized Chatbot Needs a System Prompt (Claude on Amazon Bedrock)

Claude is a general-purpose assistant. A chatbot built for one job, such as support for cloud hosting on AWS, needs something narrower: an assistant that follows specific guidelines and stays on topic. The tool for this is the system prompt, a piece of instruction text supplied separately from the user's messages that controls how Claude responds.

A first instinct is to pack the rules into each user message, with lines such as "mention AWS services" and "don't mention competitors" placed above the actual question. That design has four weaknesses. The developer must predict every question and edge case. The list of rules grows long and repetitive. Users can see the internal instructions, which clutters the conversation. And the right rules shift depending on what is being asked.

A system prompt can take a different route. Rather than enumerating do's and don'ts, it names a role, usually a particular kind of professional, and Claude answers the way that person naturally would. Told that it is an AWS cloud support specialist, Claude takes on the mindset and constraints of that job. Its answers become consistent, they stay focused and on-brand, and the developer no longer has to foresee every scenario.

Order matters here. On Amazon Bedrock the system prompt is processed ahead of all user messages in the conversation, so Claude already knows its role by the time it reads the first thing a user typed.